**Q: My app lets people fix a typo in an earlier message while a tool call is in flight. Can I stop Claude Sonnet 5.5 from failing the request when the history no longer matches its thinking?**

Yes. Set `thinking.block_binding.prefix_mismatch_behavior` to `"drop_block"`, using the `thinking-binding-controls-2026-08-01` beta header. On Claude Sonnet 5.5, each thinking block is bound to the system prompt, tools and messages that came before it, so editing an earlier turn makes the block stale. Under `"error"` the Claude API returns a 400. Under `"drop_block"` the request succeeds: the API removes the stale thinking block and reports the removal in the response's `input_transformations`.

There is a cost. Claude continues the task without the reasoning in the dropped block. In a Claude Cookbook test, an edited history sent with `"drop_block"` finished with `stop_reason=end_turn`.